**Q: My local host runs scheduled tasks through the Claude Agent SDK for TypeScript and declares them as scheduled fires, but the declaration isn't honored. What am I missing?**

Most likely an environment variable. Version 0.3.280 added an optional `fireReason` to the task-notification `SDKMessageOrigin`, with a condition attached: a local host's declared scheduled-task fire is honored only in a process that the host started with this setting.

```
CLAUDE_CODE_HOST_SCHEDULED_RUN=1
```

Check how your host launches the process for scheduled runs. If the process was started without that variable, the declared fire is not honored.